Client code that sends confirmations only for tools it configured as `always_ask` has a gap in Claude Managed Agents: a tool under the `auto` policy can also need a decision when the server reaches no determination. Reading the outcome from the event catches both situations, as in this TypeScript condition for MCP tool calls:

```ts
if (event.type === 'agent.mcp_tool_use' && event.evaluated_permission === 'ask') {
  // send user.tool_confirmation
}
```

The gate to use for every tool-use event type is `evaluated_permission === 'ask'`.